**My sales dropped and I don't know why. I believe Windsor.ai for E-commerce has something for investigations that take several steps. True?**

True. The Windsor.ai for E-commerce plugin for Claude includes `ecommerce-analyst`, described as an e-commerce analyst for Windsor.ai. It is intended for multi-step work, and diagnosing a drop in sales is one of the examples given for it. Its reach spans all six platforms that the plugin covers: Shopify, Amazon Seller Central, WooCommerce, BigCommerce, Klaviyo and Google Merchant Center. That puts stores, an Amazon account, Klaviyo email and SMS, and a Merchant Center feed within the scope of one analyst.